# Briefing: Assigning, Updating and Deleting in Zoom Phone Rooms and Voicemail

**Subject.** This briefing covers Zoom Phone API calls that change a Zoom Room's calling plans and phone numbers, and calls that act on a single voicemail. They are listed in the Zoom Phone reference of the Zoom plugin's rest-api skill in anthropics/knowledge-work-plugins, whose methods and paths are generated from Zoom's official API Hub OpenAPI document. The base URL is `https://api.zoom.us/v2`.

**Room assignments.** The Zoom Rooms tag, a group of related endpoints, contains 10 operations, every one under `/phone/rooms`. Six of them list, add, get, update or remove rooms. The other four come in assign-and-remove pairs:

```
POST   /phone/rooms/{roomId}/calling_plans
DELETE /phone/rooms/{roomId}/calling_plans/{type}
POST   /phone/rooms/{roomId}/phone_numbers
DELETE /phone/rooms/{roomId}/phone_numbers/{phoneNumberId}
```

In that order, their operation IDs (the names used in the OpenAPI document) are `assignCallingPlanToRoom`, `unassignCallingPlanFromRoom`, `assignPhoneNumberToZoomRoom` and `UnassignPhoneNumberFromZoomRoom`. Each POST assigns calling plans or phone numbers to the room and needs only `{roomId}` in the path. Each DELETE removes one item and names it in a final path segment: `{type}` for a calling plan, `{phoneNumberId}` for a phone number.

**Single voicemails.** One path, `/phone/voice_mails/{voicemailId}`, carries three methods. PATCH (`updateVoicemailReadStatus`) updates the read status, DELETE (`deleteVoicemail`) deletes the voicemail, and GET (`getVoicemailDetails`) returns its details.

**Before implementation.** The reference serves for endpoint discovery and inventory. It directs developers to each operation's API Hub page for the exact scopes, because scope names are defined per operation and are frequently granular.